Claude for Google Workspace is an add-on from Anthropic, offered in beta, for using Claude in Google Docs, Google Sheets and Google Slides. It supports two ways of working. A user can bring Claude into those Google Workspace apps and have it draft, analyze and build in the file that is open, or the user can work on their files directly in Claude.